Adding a name to `mcp.private_hostnames` fixes one cause of missing Model Context Protocol (MCP) tools in self-hosted Claude Managed Agents. The server's default is to connect to a name in `mcp.allowed_hostnames` only at a public address, so a name that resolves only to private addresses lets the agent save but leaves it without tools. The second listing is written without a port. It suits names that resolve into `10.0.0.0/8`, `172.16.0.0/12`, or `192.168.0.0/16` and whose DNS records you control. Apply the change after editing the settings file.